A subtitling service for cooking videos keeps a table that maps each Claude API error type to the exact situation believed to cause it. The developer reasons that the table can never go stale, since the service always sends the same `anthropic-version` header.

Staying on one version is a narrower guarantee than that. Within a version, Anthropic preserves existing input and output parameters, but it may change the conditions under which specific error types occur. It may also add new variants to enum-like output values, meaning fields whose value comes from a set of named options, such as streaming event types.

Two adjustments follow for the subtitling service. Its error table should be treated as a current description that may need revising, and any code that branches on an enum-like value needs a default path for variants it has not met.